# Code review: a minimal `multiagent` block in Claude Managed Agents

The change under review adds multiagent orchestration (beta) to an agent definition that runs on the Claude API. The author's description says that it "only turns on a few helpers".

```json
{
  "multiagent": { "type": "multiagent_20261001" }
}
```

**Comment 1: the block enables more than the description says.** With `multiagent_20261001`, both `subagents` and `workflows` are on by default. Each also has `inline_agents` on, which is the setting for agents that the agent or a workflow defines itself. Please confirm that all of this is intended.

**Comment 2: workflows can start many agents.** In a dynamic workflow the agent writes a program that runs many agents in phases and combines their results. The server runs that program in the background as a single workflow run. Its agents are either defined by the workflow or chosen from a list that we supply.

**Comment 3: the 25-thread limit will not bound spending.** A session may have no more than 25 child threads at once, counting idle ones, and subagent delegation stops at one level. A workflow run's threads are excluded from that count, as are advisor threads, so the limit does not restrict the size of a run.

**Comment 4: add a session budget.** Every agent in a run uses tokens. A session budget caps the spend of the whole session, including its workflow runs. Watch the unit when setting it: the amount is in cents, so "500" is $5.

**Verdict.** Approve once the defaults are confirmed and the sessions that run this agent have a budget.